**Once Picsart Media Studio renders something, it's final, right? If I want a change I'd have to start from scratch?**

That isn't how it works. Every result from Picsart Media Studio, the Picsart plugin in the Claude marketplace, is an editable scene. You can refine that scene and render it again, so a first render does not lock anything in.

Results can also be saved to your Picsart Drive. The listing says they "can be saved" there, which makes it an available option. As an example, if you had the plugin join three clips into a 9:16 video, that result would be a scene you could adjust, render once more, and then save to Picsart Drive.